**Repairing a Python `for` line that lacks its colon**

Python requires a colon at the end of `for num in range(2, limit + 1)`, so a `primes.py` without it has a syntax error. The repair can be stated as two strings, the broken text and the corrected text. Claude sends them through the Claude Messages API as the `input` of a `tool_use` block:

```json
{"command": "str_replace", "path": "primes.py", "old_str": "for num in range(2, limit + 1)", "new_str": "for num in range(2, limit + 1):"}
```

The broken text has to match the file exactly, whitespace included. This is the `str_replace` command of the text editor tool, `str_replace_based_edit_tool`.